**Which `doctor` messages tell me that the Agent Proxy key itself is the problem?**

Run `claude self-hosted-agent-proxy doctor` as the proxy's account and read the `API:` line. Three messages point to a key that is wrong, expired, revoked, or not recognized. Two are direct: `refused the agent proxy key` and `this key doesn't match our records`. The third, `refused to trade the agent proxy key`, counts when its reason is a revoked key or token or an unrecognized key; that reason appears after `deleted or different environment:`. In each case, replace the Agent Proxy key and then restart the self-hosted Agent Proxy. If the key may have leaked, follow the procedure for responding to a leaked Agent Proxy key.